**Why does Claude Opus 5.5 reject `"updates"` as an unknown `display` value? A colleague uses it fine.**

Most likely your request lacks the beta. `thinking.display: "updates"`, a value for the `display` field of the thinking configuration, requires beta `thinking-display-updates-2026-08-18`. Without it, `"updates"` is rejected as unknown. Pass the beta value in the way your platform expects.

The option is in beta on the Claude API, Claude Platform on AWS, Amazon Bedrock, Vertex AI and Microsoft Foundry. Claude Opus 5.5 supports it, as do Claude Opus 5.6, Claude Fable 5, Fable 5.1, Fable 5.2, Claude Mythos 5.1, Mythos 5.2, Claude Sonnet 5.6 and Claude Sonnet 5.5 (with adaptive thinking).